**`PRAGMA integrity_check` on my exported Claude Office add-in database failed with `no such collation sequence: IDBKEY`. So the export is corrupt, right?**

No. On macOS, both `PRAGMA integrity_check` and `SELECT count(*)` fail with `no such collation sequence: IDBKEY` on the Claude Office add-in's IndexedDB SQLite files. A collation is a rule for comparing and ordering values. WebKit registers the `IDBKEY` collation at runtime, and the `sqlite3` CLI has no way to do that. The same error appears on the original file, so it tells you nothing about the copy and isn't corruption. To check a macOS export, run this on both files and look for matching totals:

```bash
sqlite3 <path>/IndexedDB.sqlite3 'SELECT sum(length(value)) FROM Records;'
```